A jump host, once given to an SSH remote session host that Claude Desktop on Windows keeps on its built-in SSH client, moves that host to the OpenSSH client. The switch isn't immediate. It happens at the host's first connection after the user quits and reopens Claude Desktop. Before that restart, the built-in client keeps making the connection, and it connects to the host without going through the jump host.